Between two patient appointments, a physiotherapist named Amara has about ten free minutes. She has been working through "AI Capabilities and Limitations" on Claude Academy and stopped yesterday after the lesson "Steerability". She does not want to begin something that she will have to abandon halfway, and she would like to know how close she is to the end.

The next lesson fits her gap. "Try It Out: Steerability" takes 5 minutes and is lesson 11 of 13 in the course. It sits in the Steerability section, directly after the lesson "Steerability" and directly before "When Properties Collide".

Amara can open the course, choose "Try It Out: Steerability" from the lesson list, and finish it before her next patient arrives. Two lessons are then left, "When Properties Collide" and "Next Steps", followed by the course quiz and the completion badge.